Some tasks call for so many agents that a single Claude Code conversation cannot coordinate them all. In other cases the goal is to have the coordination itself written down as code that a person can read and run again later. Either need points to a dynamic workflow, the JavaScript script Claude writes to orchestrate many subagents at once. Access requires a paid plan, the Anthropic API, Amazon Bedrock, Google Cloud's Agent Platform or Microsoft Foundry, and Pro users switch it on through `/config`.